After reading that a tightly limited feature can serve all of its customers under Enterprise Frontier Safeguards (EFS), an engineer assumes the same holds for her warehouse labeling service. That service runs on Claude Platform on AWS, and a second version may offer zero data retention (ZDR).

The assumption isn't safe to make. Her service is a non-promptable offering, meaning it reliably limits the instructions to Claude, the output, or both. For these offerings, which end customers (her own customers) must be eligible depends on what is offered and where. The serve-everyone rule she read describes EFS on Claude Platform. For EFS on a cloud platform, including Claude Platform on AWS, she begins with the requirements for each kind of offering. For ZDR, which is offered on certain models, she asks her Anthropic account team how the eligibility check applies.